A case officer at a national regulator has been told to open a line of communication with Anthropic, the company behind Claude. She has the company name and a deadline, and she does not want her message to end up with people who handle ordinary user questions. Anthropic has a designated point of contact for her situation: government authorities and regulators can reach Anthropic directly by email at a dedicated address. To find it, she opens the Claude Help Center article titled "Point of Contact for Authorities and Regulators" and writes to the address listed there. She qualifies because she is acting for a regulator. The address is reserved for government authorities and regulators, and other types of inquiries go through separate mechanisms.